Strict validation against a fixed list of tool categories can break an Inference hooks AI security server (Claude Enterprise only) when Anthropic introduces a new category. The correct handling is to still return allow or deny, without raising an error, and to assume no companion fields such as `tool_type` or `origin` will be present. The field that can carry an unfamiliar category is `type` in the `tool_info` object, found on each `tool_use` block of a tool call frame.